Dependency updates pile up at a public library's IT desk, which looks after a Java catalog service built with Gradle, a PHP events calendar and a Python import tool managed with Poetry. One administrator wants an agent that can build and test all three without a custom machine.

Cloud sandboxes in Claude Managed Agents (beta) have each piece installed. Java is OpenJDK 21, with both Maven and Gradle. PHP is version 8.3, with Composer for packages. For Python, the package managers pip, uv and Poetry are available, so the import tool keeps its current workflow.

The administrator should check the projects against OpenJDK 21 and PHP 8.3, since those are the versions provided. The list holds for `cloud` environments on Anthropic-managed infrastructure; a self-hosted sandbox has whatever your worker provides.